Placement of an on-demand `compaction` block (the signed summary from the Claude API beta `compact-2026-09-04`) allows two forms. It can be an `assistant` message by itself at the head of `messages`, or the opening content block of the first message, whichever of `user` or `assistant` that message is. Either way nothing precedes it. The application deletes precisely the messages that were summarized. A summarized message left ahead of the block makes the request fail with a 400 error, `compaction_block_misplaced`.